Claude Haiku 3 (`claude-3-haiku-20240307`) and Claude Haiku 3.5 (`claude-3-5-haiku-20241022`) are retired models and are no longer available. Haiku 3.5 retired on February 19, 2026, and Haiku 3 followed on April 20, 2026. Those dates apply to the Claude API, Claude Platform on AWS, Claude Models on Google Cloud (Anthropic managed) and Microsoft Foundry, while Amazon Bedrock and Claude Models on Google Cloud (Google managed) set their own schedules. For both models, the suggested successor is Claude Haiku 5.5, model ID `claude-haiku-5-5`.